Bringing a billion customers to the crypto economy is a goal that one Anthropic customer expects Claude to help with, along with building solutions for different customer segments. By this customer's own account, Anthropic's multi-cloud solution went beyond its performance benchmarks and satisfied every one of its security requirements. The customer making these statements is Coinbase, quoted on Anthropic's page for financial services.